Two models share the work in a data-pipeline debugger: Claude Opus 5.5 and Claude Fable 5.1. The team must decide which one diagnoses first and which takes over, without discarding the reasoning built so far.

Order decides it, because reading is one-way. Claude Fable 5.1, like Claude Mythos 5.1, reads Claude Opus 5.5's thinking blocks (reasoning replayed from earlier turns), so starting on Claude Opus 5.5 and moving up keeps them. Claude Opus 5.5 reads no blocks from Claude Fable or Claude Mythos models.

The reverse order is therefore a downgrade. The Claude Fable 5.1 blocks are left out of that request, reported as `model_binding_mismatch` when the preserved-thinking beta header is on, and the call returns 200 whether `prefix_mismatch_behavior` is `"error"` or `"drop_block"`. Model switches behave this way on every platform offering both models.